**Can an error show up after a Claude stream has started?**

*I've always assumed that once events start flowing, the request has succeeded. Overload means HTTP 529, right?*

That holds for non-streaming calls, but streaming has another path. The Claude API occasionally delivers errors inside the Messages event stream itself, as a server-sent event named `error`. During periods of high usage, for instance, you might get an `overloaded_error`, the condition that a non-streaming request would normally report as HTTP 529:

```sse
event: error
data: {"type": "error", "error": {"type": "overloaded_error", "message": "Overloaded"}}
```

If you read the raw events yourself, watch for the `error` event name as well as the HTTP status. The nested `error` object gives the error's `type` and its `message`.